The `modernize-assess` command of the code-modernization plugin for Claude Code looks for the code to assess at `legacy/$system`, where `$system` is the system name passed to it. That path is often a symlink to the code's real location, so the command instructs Claude to report the target in one line, using `readlink legacy/$system`, before beginning. A missing `legacy/$system` halts the command, since nothing can run without the code. The stated fix is:

```
/code-modernization:modernize $system --source <path to the code>
```